At a newspaper, a developer named Hana supports editors whose Claude Managed Agents pull in web pages. The managing editor asks her for a list of everything Terraform can report about how each agent retrieves pages, including which sites are allowed or blocked.

Hana finds it in the Anthropic Terraform provider (`anthropics/anthropic`, currently a public beta). Its `anthropic_beta_agents` data source returns agents, and `items.tools.agent_toolset_20260401.configs.web_fetch` has six read-only attributes:

- `allowed_domains` (List of String)
- `blocked_domains` (List of String)
- `enabled` (Boolean)
- `max_content_tokens` (Number)
- `permission_policy` (Attributes), the permission policy for tool execution
- `url_sources` (Attributes), which sources contribute URLs the tool may fetch

The two domain lists address the editor's question about sites. The `web_fetch` config carries more than the `glob`, `grep` and `read` configs, which have only `enabled` and `permission_policy`. All six attributes are read-only in this data source.